**Q: Where do the Claude Managed Agents docs live, and which concepts should I get straight before a design review?**

They are on platform.claude.com, under `https://platform.claude.com/docs/en/managed-agents/`. Four concepts make up the high-level architecture: agents, sessions, environments and vaults. The Overview page is the one that describes how those four fit together, so read it first.

Each piece then has a page of its own. Agent Setup handles agents and their parameters. Sessions describes the session lifecycle and resume rules. Environments covers cloud and networking config, management endpoints and the reuse model. Vaults covers the credential side, including adding and rotating credentials. For a design review, being able to place all four on a whiteboard is the sensible starting point.